**Q: Which nf-core pipeline and version does the nextflow-development skill use for each kind of sequencing data?**

Each data type maps to one pipeline at a fixed version in the `nextflow-development` skill of Anthropic's Bio-Research plugin:

| Data type | Pipeline | Version | Goal |
|---|---|---|---|
| RNA-seq | `rnaseq` | 3.22.2 | Gene expression |
| WGS/WES | `sarek` | 3.7.1 | Variant calling |
| ATAC-seq | `atacseq` | 2.1.2 | Chromatin accessibility |

WGS/WES stands for whole-genome or whole-exome sequencing. The data type can also be detected automatically from the files:

```bash
python scripts/detect_data_type.py /path/to/data
```

Pipeline selection is Step 2 of the workflow and is a decision point, so the skill tells Claude to confirm the choice with the user before proceeding.